**How ap-processor orders a payment run**

The ap-processor skill in Anthropic's Small Business plugin sorts bills into a proposed payment run, meaning a batch of bills put forward for payment, in four tiers:

1. **Already late**: anything past due, with how late it is and any relationship risk noted.
2. **Early-pay discount worth taking**: bills where paying early saves money.
3. **Due within the run window**: normally the next 7 to 14 days.
4. **Everything else**: held.

The skill's Payment Run reference gives Claude this order for building the proposal.